**Hiding spinner tips and seeing which model replied in Claude Code**

Finding out which model produced a given reply became possible in Claude Code's transcript mode on September 12, 2025, when version 1.0.112 added the generating model to each assistant message. Users who did not want spinner tips were served by that release too, because it provided a setting to disable them, named `spinnerTipsEnabled`.